Modern cloud-native systems prefer stateless services because such services are resilient and scale well. A server that can interpret a new request only by remembering session state from earlier ones works against that design. Model Context Protocol (MCP) servers were in this position under the stateful model, and SEP-2575, "Make MCP Stateless" (created 2025-06-18), identified this dependence on retained state as the core issue it set out to address.